Getting cost-quality numbers that can be trusted from an LLM eval that already exists involves two separate jobs: checking the eval for common reliability problems, and running it across models and parameters to reach a recommendation. Anthropic's eval-audit-and-sweep workshop skill calls the first job Phase 1 and the second Phase 2. Neither phase requires the other, so the audit alone, the sweep alone, or the pair together are all valid requests.